An accountant reviewing a client's cash forecast wants to follow the money date by date and confirm that no period was skipped.

In the workbook produced by the cash-flow-snapshot skill, from Anthropic's small-business plugin, the Detail sheet serves him. All transactions are grouped by forecast window (0–30, 31–60 and 61–90 days) and sorted by date within each group. A running net column shows cumulative inflows minus outflows within the window, and a subtotal row at the bottom of each window gives total inflows, total outflows and net. Past transactions are greyed out in a separate section at the bottom for reference. All three windows get rows even when one is empty; in that case a placeholder row reads "No transactions in this window", so he can tell an empty period from a missing one.